The one-level delegation rule of Claude Managed Agents (beta) forbids a roster member from having its own `multiagent` field. A roster is the list of agents to which a coordinator hands work. The form of the member's block makes no difference: `multiagent_20261001` and the older `coordinator` type are both refused. Enforcement happens when the coordinator is saved, where `agents.create()` or `agents.update()` fails with a validation error. The platform does not accept the nested setup and silently flatten it.